Web frameworks differ in the success code a route returns, and a developer wiring up an endpoint for Claude Managed Agents webhooks does not have to force a specific one. Whether the server replies 200, 202 or 204, Anthropic treats the delivery as acknowledged, because the only requirement is a status in the 2xx class. That reply is the last step of handling a verified event, after the code has branched on `data.type` and fetched the resource through an ID such as `data.session_id`.